An issue-triage tool for open-source maintainers needs to reach GitHub's tool server. The developer found where the server address goes but is hunting for a token field beside it.

Claude Managed Agents (beta, header `managed-agents-2026-04-01`) splits this across two requests. The MCP server is declared on the agent, in the `mcp_servers` array of the CreateAgent body, with a `type`, a `name` and a `url`:

```json
"mcp_servers": [
  { "type": "url", "name": "github", "url": "https://api.githubcopilot.com/mcp/" }
]
```

Credentials arrive with the session. The CreateSession body has an optional `vault_ids` list, and the vaults it names supply MCP auth and environment variables:

```json
{
  "agent": "agent_abc123",
  "environment_id": "env_abc123",
  "vault_ids": ["vlt_abc123"]
}
```

An agent may declare up to 20 MCP servers, each under a unique name.